An onboarding specialist at a call center asks an engineer to build a Zoom job that pulls the full roster, opens accounts for a new class of agents, reports a summary, and switches features for many people at once. The engineer's draft lists the permissions without any ending.

That draft does not match the granular OAuth scopes reference in the partner-built Zoom plugin (anthropics/knowledge-work-plugins). Most Zoom Users endpoints list an unsuffixed scope, but four list only `:admin` and `:master` forms, and they are the four this job needs:

```
List users                       user:read:list_users:admin   user:read:list_users:master
Create users                     user:write:user:admin        user:write:user:master
Get user summary                 user:read:summary:admin      user:read:summary:master
Bulk update features for users   user:write:feature:admin     user:write:feature:master
```

A scope is the OAuth permission string for an endpoint. The engineer fixes the draft by adding one of the two listed suffixes to each string.